Greenhouse sensors feed a monitoring daemon written in Rust, and its engineer wants Claude to call a function that reads recent humidity values. A colleague mentioned an SDK helper that executes such calls automatically and keeps going until Claude is finished, but the engineer cannot locate it.

That helper is the tool runner, a beta feature of the Claude SDKs for Python, TypeScript, C#, Go, Java, PHP and Ruby. The Rust SDK doesn't have one. Rust developers use the manual tool-use loop, in which their own code handles what the runner would otherwise automate: running the tool when Claude calls it, returning the tool results, handling the request/response cycle and managing conversation state.

The manual loop is also the recommended choice in the other languages when an application needs human-in-the-loop approval, custom logging or conditional execution.